Deeds, leases, closing statements, purchase agreements and contracts for real estate work appear in a Claude marketplace listing alongside lesson plans, curricula, handouts and quizzes for educators. The listing also covers logos, graphics, slogans, advertising campaigns and press releases for agencies, and stories, articles, newsletters, help documentation and blog entries for creators. All of these are presented as things to make with Send, the plugin that turns HTML built in Claude into a sharable link.